**Defaults and opt-ins in the On-Call Kit's ONCALL.md**

Anthropic's On-Call Kit (anthropics/oncall-kit) ships a policy template, `templates/ONCALL.md`, in which three features have a default and an optional alternative.

| Feature | Default | Opt-in |
|---|---|---|
| Installing alert rules | **human installs**: Claude drafts, a human pastes, and the kit stays fully read-only | **alert-editor extension**: Claude may create new rules after per-rule approval in the channel |
| Status | No standing service; Claude answers on request from open incident records plus health signals that the team chose | The `weather` skill (routine 6 in `templates/routines.md`), an event-gated standing report |
| Morning sitrep (situation report) | Off | Weekdays at a time the team sets |

Each opt-in has limits. The alert-editor extension is additive only: it never modifies, deletes or silences an existing rule, every write is logged to `lessons.md`, and the credential is noted in `STACK.md`. In either mode, proposals are paste-ready monitor JSON, Terraform, PromQL or UI steps, never prose. The weather skill uses four mood tiers (sunny, partly_cloudy, overcast, stormy), and it reads their boundaries from values set in the setup Interview instead of inventing them (CLAUDE.md rule 15). The sitrep reads `paging-log.md`, `lessons.md` and the open incident records, and stays silent when there is genuinely nothing to say. Alongside it, a weekly handoff runs at a cadence and in a channel that the team names.

The read-only guarantee, by contrast, has no allowlist and nothing to configure. It says that the agent never changes the state of any monitored system and that humans perform all mitigation. Outputs are confined to channel messages, entries in `lessons.md`, `paging-log.md` and `eval/shadow-log.md`, weather report page updates if opted in, proposed diffs as PRs, and pages where a pager is bound.